`/auto-mode-setup` is a Claude Code command that runs a guided setup for auto mode, teaching it about the user's environment. An entry in Anthropic's Claude changelog announced that the command is now supported in sessions on three cloud platforms: Amazon Bedrock, Google Cloud, and Microsoft Foundry. The entry was filed under the Engineering department and the API account type.

```
/auto-mode-setup
```